**`request_id`: where it is and what it's for**

`request_id` is found in the response body of a Claude Tag API request. Include it when you contact support about that request. It differs from `error.details.error_code`, which an error response can hold when one status has several causes and which you look up to find a fix yourself. The Claude Tag API is in beta and is available to Claude Enterprise organizations only.